Curators at a natural-history museum want the longest audio-guide scripts they can get from their exhibit notes, plus a log line saying what ended each one and how much was written.

With the Anthropic Python SDK, one call to the Claude Messages API and a match on `stop_reason` (why generation ended) supplies both, with no input token counting:

```python
response = client.beta.messages.create(
    model="claude-opus-5-6",
    messages=[{"role": "user", "content": prompt}],
    max_tokens=20000,
)
count = response.usage.output_tokens

match response.stop_reason:
    case "model_context_window_exceeded":
        print(f"{count} tokens, context limit reached")
    case "max_tokens":
        print(f"{count} tokens, max_tokens reached")
    case _:
        print(f"{count} tokens, natural completion")
```

The first case means the script got the most tokens possible given the size of the notes. The second means exactly the requested amount was generated. This pattern treats every other value as natural completion. The limit is 20000 because the Python SDK requires streaming for `max_tokens` above about 21k.